The reg-feed-watcher skill, part of the regulatory-legal plugin in Anthropic's claude-for-legal GitHub repository, sorts every regulatory item it pulls into a materiality tier during Step 2 (Classify). It matches each item against the threshold stored in `~/.claude/plugins/config/claude-for-legal/regulatory-legal/CLAUDE.md`. A final rule usually lands in "always material". A proposed rule (NPRM) is usually "review-worthy", and its comment deadline is always logged. Guidance is review-worthy, while a speech, blog or statement is FYI or skipped, depending on the threshold.